# Troubleshooting: refusal messages from `permissions.denyInsteadOfPrompting` in Claude Code

`permissions.denyInsteadOfPrompting` (Claude Code v2.1.319 or later) makes Claude Code deny a tool call that would otherwise wait on a permission prompt. It produces three messages. Each one reports refused calls, and none is a prompt, so nothing is waiting for your answer.

**Symptom: a tool call comes back refused.** The denial that Claude reads can begin with this text:

```text
Permission for this tool use was denied. It requires approval, and this session has no approval surface
```

The call needed approval, and no allow rule, permission mode or auto mode classifier decision approved it. The turn continues. To allow most calls that would otherwise prompt, answer from a `PermissionRequest` hook.

**Symptom: your script sees a denial in `stream-json` output.** In runs that emit a `permission_denied` message, the `decision_reason` reads:

```text
no approval surface in this session; permission request denied automatically
```

**Symptom: an auto mode turn stops early.** Auto mode uses a background classifier to check actions such as shell commands and network requests before they run. With the setting on, the turn ends once 20 consecutive calls have been blocked by the classifier or refused by a safety check. You then see:

```text
20 actions were refused and no work went ahead in between, so Claude stopped.
```

In a non-interactive `-p` run, that turn is reported as `error_during_execution`.

**Symptom: the session really is waiting.** The setting doesn't cover the workspace trust dialog or project MCP server approval. A session can still pause on either, so answer both before you leave it running.